Loading skills from a GitHub repository in Claude Managed Agents (beta) depends on two conditions. First, the session must run in a cloud sandbox: self-hosted sandboxes don't support GitHub repository resources, so there is no mounted repository to scan. Second, the agent needs the `read` tool from the agent toolset, since discovery relies on it. That tool is enabled by default, and an agent that has it disabled doesn't load repository skills. On Amazon Bedrock, agents get skills from folders, without a GitHub repository or the Skills API.